**Moving an extraction service between providers**

A service that pulls typed fields out of emails can move from the Claude API to Microsoft Foundry, Amazon Bedrock, Amazon Bedrock (bedrock-runtime), Claude Platform on AWS, or either the Google managed or Anthropic managed version of Claude Models on Google Cloud and still request schema-following responses. Every Claude model supports them through the Messages API. Rebuilding the service on Managed Agents would lose the capability, since Managed Agents doesn't offer structured outputs.